**Q: Is there a way to see through the API which skills people in my company are using? We're on a Team plan at the moment, if that matters.**

It does matter. The Claude API has a Get Skill Usage endpoint that reports per-skill usage metrics for an organization, but it is available to organizations on a Claude Enterprise plan. You call it with a GET request to `https://api.anthropic.com/v1/organizations/analytics/skills`, and the API key you send must have the `read:analytics` scope.

Results come back sorted by skill name, with cursor-based pagination. Data is typically available with a 1-day lag, may be revised by a few percent over the following days, and goes back no earlier than 2026-01-01.